Twelve practice-area plugins, five managed-agent cookbooks and 16 or more connectors make up the inventory that Anthropic gives for Claude for Legal, its set of tools for legal work in the anthropics/claude-for-legal repository on GitHub. A newcomer who wants the shortest route to a working plugin reads QUICKSTART.md, which advertises an install time of 60 seconds. Anyone who needs complete documentation turns to README.md instead.